A hospital IT developer has attached eighteen tools to a scheduling agent and is about to break it into several agents because it keeps picking the wrong one. Anthropic's article "Building multi-agent systems: When and how to use them" (January 23, 2026) suggests a step to try first.

Once an agent has 15-20+ tools, the article says, the model spends significant context and attention understanding its options. Before adopting a multi-agent architecture, Anthropic advises considering the Tool Search Tool. It lets Claude discover tools dynamically, on demand, instead of loading every tool definition upfront. According to Anthropic, this can reduce token usage by up to 85% while improving tool selection accuracy. Since multi-agent systems typically use 3 to 10 times more tokens than single-agent ones, keeping one agent and adding tool search is worth evaluating before the split.